Anthropic's article "Don't let infrastructure slow down your agent build" compares how a single LLM call, a workflow and an agent are tested. A single call can be tested by comparing its output with an expected one. A workflow follows a path set in code, so each of its steps can be tested in that same way. An agent acts on systems over many steps, and a test of it therefore needs tools to call, data behind those tools, and a way to check what changed.